One model has effort, the setting that trades response thoroughness against token efficiency, listed on the Claude API and nowhere else. It is missing from the effort lists for Microsoft Foundry, Claude Models on Google Cloud, Claude Platform on AWS, Amazon Bedrock and Amazon Bedrock (bedrock-runtime). That model is Claude Mythos Preview, for which the Claude API shows effort as available through Managed Agents as well as the Messages API.